A practice administrator who tidies the firm's systems keeps finding entries nobody remembers making. She asks how advisors would learn that an assistant added something while preparing a review.

The `/pre-meeting` skill in Anthropic's Claude for Financial Advisors plugin tells Claude to name, in plain English in the close of its reply, anything it created or renamed in a connected system. It gives one short line per write, unprompted, and only for writes that actually happened. The skill's example reads: "Along the way, in order to generate these materials, I created the Henderson Family — Pre-Meeting 2026-09-25 portfolio for you in [system]." The line is a report, not a second request for approval. Giving the name and location lets the advisor find the item later, since the plugin has no tool that deletes it.